The Fullstory connector lets Claude map a session and then zoom to the moment that matters. Claude reads a compact timeline first. It then jumps to the timestamp where things broke and pulls the screenshot, the DOM and a before/after screen diff. According to the connector's listing on the Claude marketplace, working in this order keeps context light.